A staff lawyer at a retailer with disputes in both New York and London assumes her emails to executives are protected in both places because she is a lawyer.

The privilege-log-review skill in the litigation-legal plugin of Anthropic's claude-for-legal repository treats in-house counsel privilege as jurisdiction-specific and contested, and tells Claude to check the jurisdiction before classifying any such communication as privileged.

In the US, the skill says, in-house counsel communications are generally privileged when made for the purpose of obtaining or providing legal advice and the attorney is acting in a legal, not business, capacity. That legal-versus-business distinction is fact-specific and contested. In the UK, in-house counsel privilege is generally recognized, but the "dominant purpose" test applies and the distinction between legal and commercial advice is scrutinized. Her job title alone does not settle the question in either country.